**Why a percentage alone is not enough**

"33% faster than baseline" does not reveal whether a Claude-powered app takes 2 s or 20 s. Production behavior is experienced in seconds, dollars and tokens, so an eval summary should open with figures like 19.8 s/turn, $0.031/call and 480 output tokens before any comparison with a baseline. The rule for these side-channel metrics, the non-quality measurements taken on each case, is absolute numbers first and relative changes second.